**Q: Where do I get the Claude Code plugin for the commerce agent blueprint, and what's it for?**

The plugin is available in the same repository as Anthropic's open blueprint for commerce agents on Claude, so it sits alongside the two agents and the four vertical implementations. Its job is to take the blueprint and the reference implementation a team has chosen and start building in Claude Code. Anthropic also describes it as a plugin to wire the blueprint to a company's own catalog. Anthropic sums up the workflow as "Fork it, run it, and ask Claude Code to make it yours."